End customer applications for zero data retention (ZDR) are one of the paths for organizations using user profiles on the Claude API. The path applies when Anthropic has told an organization that its end customers, the customers who use Claude through its product or platform, apply to Anthropic for ZDR. In that case the organization doesn't check their eligibility itself.